**Q: Which component would I replace if I want hillclimb reports for results produced by our in-house eval runner: the part that draws the HTML, or something else?**

Replace the adapter and leave the renderer alone. The hillclimb eval report in the Claude API skill is built in two stages. The adapter reads the run directory, whatever its layout happens to be, and describes the run in `state.json`. The renderer takes that file and produces `report.html`. Nothing else passes between the two stages: `state.json` is the single handoff, and its shape is defined by the hillclimb state schema v2. An adapter for your in-house runner therefore has one job, which is emitting a `state.json` that conforms to that schema.